**Two things on my list for our managed Claude Desktop install: supply company-level instructions, and bypass the domain check that WebFetch does. Which keys, and where do they go in the JSON?**

Both came in the same release, Claude Desktop v1.37937.0 on 2026-08-25. `organizationInstructions` is a `string` that holds your organization instructions. `skipWebFetchPreflight` is a `boolean` that skips the WebFetch domain check.

For plist or registry deployment through MDM, use those key names directly. For JSON configuration, whether in a local file or served through bootstrap, the names do not change, and the two fields sit together under `workspace`:

```json
{
  "workspace": {
    "skipWebFetchPreflight": "<boolean>",
    "organizationInstructions": "<string>"
  }
}
```

Swap each placeholder for a value of the type shown.